A photo that a developer uploads for analysis, for example with the Python SDK call `client.files.upload(file=Path("photo.jpg"))`, is stored without modification. If it arrived with a signed C2PA manifest in its metadata, that manifest remains. The signing that the Claude API performs, which attaches C2PA Content Credentials issued by Anthropic, applies to supported media files that Claude produces in the code execution sandbox and that you download through the Files API.